More repetitions of an eval task make a small effect less likely, but they do not make it impossible. For that reason, a recommendation made after a rerun has to state the number of reps behind it. The report is built by comparing the two rerun variants and then listing every rerun task across all its reps on both sides, the original run included. With that in hand, Claude returns to the person with keep, fix or revert. Anthropic's single-agent-loop-kit repository gives this instruction in its `single-agent-loop` skill.